A print-shop agent was interrupted, but the developer's code sent the poster job to the press anyway. In a Claude Managed Agents session with async tools, the server can close a call before the client answers, writing an error result, while the client's code keeps running.

Track which calls have results, and check before each irreversible step. In Python:

```python
closed: set[str] = set()

def note_result(event) -> None:
    if event.type == "user.custom_tool_result":
        closed.add(event.custom_tool_use_id)
```

Skip printing if `call.id` is in `closed`. Check before starting too: for a subagent's call, a copy of the closing result usually reaches the primary thread's stream, sometimes ahead of the call's own event. Never start a call that already has a result or whose thread has terminated, which `session.thread_status_terminated` reports.

A self-hosted worker can still run a closed call, so the close can't be trusted to prevent the action there.